**When I enable domain capture on Claude Enterprise, do I get to check the impact first, and when do employees find out?**

You see the impact before confirming. Enabling domain capture, the setting that disallows non-Enterprise accounts on your verified domain, takes you through a flow with three things:

- a preview of all accounts that will be affected, with CSV export
- which accounts are in your identity provider and which aren't
- warnings about any potential issues

Employees find out as soon as you confirm. All affected accounts are notified immediately, both by email and through an in-product banner in Claude. Read the preview carefully, since domain capture can't be reversed once it is enabled.